`claude-sonnet-4-20250514` and `claude-opus-4-20250514` identify Claude Sonnet 4 and Claude Opus 4. A single announcement on April 14, 2026 deprecated both, and both were retired on the Claude API on June 15, 2026, which means that requests to them fail. Their recommended replacements differ:

| Retired model | Recommended replacement |
| --- | --- |
| `claude-sonnet-4-20250514` | `claude-sonnet-5-5` |
| `claude-opus-4-20250514` | `claude-opus-4-8` |

Partner-operated platforms, including Amazon Bedrock, set their own retirement schedules.